**Performing an action on a Zoom VOD channel**

Besides reading, updating and deleting a Video On-Demand (VOD) channel, the Zoom Events API offers a separate endpoint for channel actions. An integration calls it by sending POST to the channel's path with `/actions` added, supplying the hub ID and the channel ID:

```
POST https://api.zoom.us/v2/zoom_events/hubs/{hubId}/vod_channels/{channelId}/actions
```

In the endpoint inventory that the Zoom plugin carries in Anthropic's knowledge-work-plugins repository, this call has the operation ID `vodChannelActions`.